# Worked example: reading the archive response for a Bedrock memory store

Claude Managed Agents on Amazon Bedrock keeps agent memories in named containers called memory stores, which are attached to sessions via `resources[]`. The beta endpoint `POST /anthropic/v1/memory_stores/{memory_store_id}/archive` answers with a `BetaManagedAgentsBedrockMemoryStore` object describing the store. Anthropic's sample 200 response looks like this:

```json
{
  "id": "memstore_01Wf3kQ8tZxB2mVr7HcJ4aNd",
  "archived_at": null,
  "backend": {
    "type": "managed"
  },
  "created_at": "2026-03-15T10:00:00Z",
  "created_by": {
    "arn": "arn:aws:iam::111122223333:role/ExampleRole",
    "role_id": "AROAEXAMPLEID",
    "type": "role_actor"
  },
  "description": "Per-user preferences and project context.",
  "metadata": {},
  "name": "User Preferences",
  "resource_arn": null,
  "type": "memory_store",
  "updated_at": "2026-03-15T10:00:00Z"
}
```

Eleven top-level fields appear, and they are easier to read in groups.

**Identity.** `id` carries the store's ID, `type` is `"memory_store"`, and `resource_arn` is `null` in this sample.

**Labels.** `name` is "User Preferences", `description` says what the store holds, and `metadata` is an empty object here.

**Times.** `created_at` and `updated_at` show the same timestamp in the sample, while `archived_at` is shown as `null`.

**Nested objects.** `backend` contains one key, giving `{"type": "managed"}`. `created_by` points to an AWS IAM role through three keys: `arn` holds the role's ARN, `role_id` holds its ID, and `type` is `"role_actor"`.

Code that parses this response meets the key `type` three times: once at the top level, once inside `backend` and once inside `created_by`. Only the top-level value says that the object is a memory store.